**Is there a migrate or reassign call for moving a Claude Platform workspace, files included, over to a replacement user profile?**

There isn't. A workspace's attached user profile can't be changed, and files and other data don't move between workspaces.

For an end customer who stays with you, start by setting up a new workspace for their new user profile and moving their requests to it. Only then deal with the old side: take out what you need from the old workspace, delete anything that has to be erased, archive it, and delete the old user profile.

The sequence matters because archiving stops all requests through the workspace and can't be undone. If you offer the customer zero data retention (ZDR), review Anthropic's rules on replacing a user profile first.